**Q: New to the self-hosted Agent Proxy. Where does its secrets file live, and how does the proxy find it?**

It's a YAML file on the proxy's machine, and the proxy finds it through the `SELF_HOSTED_AGENT_PROXY_SECRETS_FILE` environment variable, which you set to the file's path.

On a VM, give the file mode 640 and the ownership `root:agent-proxy`, so the proxy's account can read it but not change it:

```bash
sudo install -m 640 -o root -g agent-proxy secrets.yaml /etc/agent-proxy/secrets.yaml
```

To set the variable there, run `sudo systemctl edit agent-proxy` and add these lines:

```ini
[Service]
Environment=SELF_HOSTED_AGENT_PROXY_SECRETS_FILE=/etc/agent-proxy/secrets.yaml
```

Restart the proxy afterward with `sudo systemctl restart agent-proxy`, and check that it started. It doesn't start if the file doesn't parse.